An Enterprise Frontier Safeguards (EFS) bucket supplied by a platform's customer comes with three things the customer should plan to keep. The first is the bucket itself, in Amazon S3 or Google Cloud Storage. The second is any key, which applies only if there is one, as a customer's own key is optional. The third is Anthropic's access to both the bucket and the key.